CLAUDE.md files are special files that Claude automatically pulls into context when starting a new conversation in Claude Code. Anthropic's guide "Scaling agentic coding across your organization" recommends that pilot users, the developers who begin a rollout, use them to document coding standards, outline gotchas and highlight best practices. The guide adds a reminder to take time to iterate on CLAUDE.md files as one would on any other agentic prompt.